A network engineer at a game studio is editing the company's proxy rules file so that Claude's model requests pass through the proxy. His draft returns a SOCKS server for that host, and his habit is to add a direct fallback after every proxy entry.

Both choices matter in Claude Desktop on 3P, the third-party deployment, where `egressProxyPacUrl` points to a proxy auto-config (PAC) file. For the inference endpoint, the address that model requests go to, the file should return an HTTP proxy in this form:

```
PROXY host:port
```

A result of `DIRECT`, or of only `SOCKS`, means no proxy, so his draft would leave those requests unproxied. The fallback has its own consequence: if `DIRECT` follows a proxy that is down, new Code sessions skip the proxy fully until it is back.